Before wiring in the rest of his app, Segun, a backend engineer new to the Claude Academy course "Introduction to Model Context Protocol", wants proof that his connection code can reach the server. Launching the whole application after every edit makes it hard to see which part failed.

The course's Python file for the Model Context Protocol (MCP) client, `mcp_client.py`, has a simple test harness at the bottom. Segun has it call one of his new methods and print the result:

```python
async with MCPClient(
    command="uv", args=["run", "mcp_server.py"]
) as client:
    result = await client.list_tools()
    print(result)
```

Then he runs the file directly:

```
uv run mcp_client.py
```

This connects to the MCP server and prints the available tools. The output should show his tool definitions, including their descriptions and input schemas.